Getting a chatbot token for Zoom Team Chat, in Zoom's tutorial sample, takes one request. The string `CLIENT_ID:CLIENT_SECRET` is base64-encoded and sent as `Authorization: Basic <credentials>` in a POST to `https://zoom.us/oauth/token`, with `grant_type=client_credentials` as the body. The token is the `access_token` field of the JSON that comes back:

```javascript
const response = await fetch('https://zoom.us/oauth/token', {
  method: 'POST',
  headers: { 'Authorization': `Basic ${credentials}` },
  body: 'grant_type=client_credentials'
});

return (await response.json()).access_token;
```

The Zoom plugin's samples reference shows this as `getChatbotToken()` from chatbot-nodejs-quickstart.